**Response shape of `GET /v1/compliance/activities`**

`GET /v1/compliance/activities`, the Claude Compliance API endpoint that lists compliance activities, returns an object with four optional top-level fields. `data` is an array of activity objects. `first_id` and `last_id` are each a string or null. `has_more` is a boolean that defaults to `false`. A page can hold fewer activities than `limit` while `has_more` is `true`, so a client keeps paging until `has_more` is `false`.